**My streaming request to the Claude API came back 200 and then died halfway with an error. How can a 200 fail, and why didn't the SDK try again?**

The 200 went out when the stream started. Having already returned that status, the API reports a later problem inside the stream itself, as an error event. One example of an error type you can check for there is `overloaded_error`. The SDK doesn't retry a request that fails this way, so dealing with it falls to your code. In the latest Python SDK, the error event surfaces as `anthropic.APIStatusError`, which you catch around the `client.messages.stream(...)` block and inspect through its `type` attribute.